**How do I tell the tunnel certificate list which tunnel I mean?**

Put the tunnel's ID in the URL. List Tunnel Certificates, the deprecated beta endpoint of the Admin API for MCP tunnels, has a single path parameter, `tunnel_id`, which is a string holding the ID of the tunnel whose certificates you want. A tunnel ID looks like `tnl_01Hx9Kp2RtQvMn3sWbYdLcF8`, so the request line for that tunnel is:

```
GET /v1/organizations/tunnels/tnl_01Hx9Kp2RtQvMn3sWbYdLcF8/certificates
```

This path will be removed after a migration window. It is superseded by `/v1/tunnels` on the Claude API, which is the one that new integrations should use.